An indie game developer needs a layout for his announcement page. He asked for one version, didn't love it, and can't say what he'd prefer.

Nate Parrott, a product designer at Anthropic, suggests asking for many versions at once. In his July 24, 2026 article on Claude Design, Anthropic's beta tool for visual work with Claude, he recommends asking for ten options and then remixing. He expects that most of the ten won't be good and says that's fine, because one or two will be. The next step is to name the parts worth keeping and ask for combinations. His example follow-up prompt reads: "I like option B and a little of option D. Give me five riffs that smoosh those together." The developer can do the same, picking his two favorite layouts and requesting five blends of them.